**Q: What should I use for desktop control with Claude Fable 5.2 or Claude Mythos 5.2? I can't tell which tool versions survive where.**

Use the computer toolset, `computer_toolset_20260801`. Both models take it wherever computer use (Claude's screenshot, mouse and keyboard tool) is offered. For Claude Fable 5.2, that includes Claude Platform on AWS.

The two earlier tool versions are more restricted. Claude Fable 5.2 and Claude Mythos 5.2 reject `computer_20251124` everywhere apart from Amazon Bedrock, and they reject `computer_20250124` on every platform, Bedrock included.

Keep the two AWS offerings separate when you plan. The `computer_20251124` exception applies to Amazon Bedrock alone, so Claude Fable 5.2 on Claude Platform on AWS needs the toolset.